**Q: Sonnet 4.6 pricing? Any discount for bulk jobs?**

Claude Sonnet 4.6 has a base price of $3 per million input tokens and $15 per million output tokens. You will see these written as $3 / MTok and $15 / MTok, where MTok means one million tokens.

For bulk work, the Batch API takes 50% off both input and output, which brings Claude Sonnet 4.6 to $1.50 / MTok for input and $7.50 / MTok for output. As an example, a workload with 10 million input tokens and 2 million output tokens costs $30 plus $30, or $60, at base prices. Sent as Batch API requests, the same workload costs $30.